A session in Claude Managed Agents (beta) is started from resources that were created earlier: the request points at an agent and an environment by their IDs instead of defining them again. A C# helper can therefore take two stored ID strings and nothing else. The method it calls is `client.Beta.Sessions.Create`.

```csharp
using Anthropic.Models.Beta.Sessions;

async Task<string> StartSession(string agentId, string environmentId)
{
    var session = await client.Beta.Sessions.Create(new()
    {
        Agent = agentId,
        EnvironmentID = environmentId,
        AsyncTools = new BetaManagedAgentsSessionAsyncToolsEnabledParams(),
    });
    return session.ID;
}
```